**My pilot row for a Claude app eval shows `usage` as all zeros. The grades look fine, so can I do the full run and backfill tokens later?**

Don't count on it. A field that is missing or zero on the pilot row (the result written by your first trial run) will be missing or zero on all N cases, and after the full run it usually can't be reconstructed. Treat the pilot row as complete only when these are all present and non-trivial:

- `model`
- `usage`
- the trace file
- every guardrail field you chose to track

All-zero `usage` fails that check no matter how good the grades look. Fix the runner and repeat the pilot until one row is complete, then launch the full run.